**Adoption numbers for a training lead**

Omar leads staff training at an insurance company and wants to know which Claude features employees actually use. The Owner of the Claude Enterprise organization plans to give him look-only access to those figures.

The Analytics admin permission on a custom role covers usage analytics, Claude Code analytics, feature adoption metrics, and surveys. The Owner sets it to "Can view" on the role's Permissions tab; Analytics has no "Can manage" level. Omar needs the "Custom" role and membership in a group assigned to that custom role. He reaches Analytics through the user menu, not organization settings.

The grant is not look-only, though. Where surveys are available, Omar can create, close, and delete them, and export responses that include each respondent's email. Where smart reports are turned on, he can also create, share, and delete them.